# A connector-based Clinical Trial Forecast run, in sequence

This timeline follows registry work in the Clinical Trial Forecast skill (Anthropic's anthropics/life-sciences repository) for a run in which the person allowed a registry connector from their organization.

**On reading a prompt.** The text in prompts/ names connectors called clinical_trials, pubmed, biorxiv, chembl and fda, and tools called WebSearch and web_fetch. The task may have none of them under those names, so the sub-agent maps each one onto what it is allowed to use. The biorxiv, chembl and fda connectors, web_search and web_fetch are used only if allowed. Any other named tool that is absent or off limits is skipped.

**Before sending a query.** The sub-agent checks the wording, because a query is text sent outside. Nothing from intake/, the folder with the person's background, may appear in a query or a fetched URL, whatever the step. Naming the forecast trial and its drug is fine because they are public, unless project.json has `asset.public` set to false. In that case the confidentiality rule in the prompt governs.

**During the search.** The connector's search tool receives the query's own filters: condition or intervention, statuses, phases and the date range from advanced_query. The sub-agent requests as many results as the group's cap, the number that the group keeps. A filter that the connector cannot apply is reported in the query's note.

**Right after a record is fetched.** The sub-agent runs the following command to obtain `fetched_at`:

```
date -u +%Y-%m-%dT%H:%M:%SZ
```

**On saving.** The record is written to raw/ctgov/<NCT>.json in the trial_record shape of reference/schemas.json. A fetched API v2 study object can instead be stored unchanged as the file's `"trial"` value, which the tools convert.